# Code Review: A Skill Lookup Script for Microsoft Foundry

A teammate submitted this shell script, which retrieves a Claude skill by ID through Microsoft Foundry using the Get Skill operation.

```bash
[ ${#SKILL_ID} -eq 32 ] || exit 1

curl https://$ANTHROPIC_FOUNDRY_RESOURCE.services.ai.azure.com/anthropic/v1/skills/$SKILL_ID \
    -H 'anthropic-version: 2026-10-21' \
    -H "Authorization: Bearer $ANTHROPIC_FOUNDRY_API_KEY" \
    -o /dev/null
```

**Comment 1: remove the length check.** The `skill_id` path parameter is a string that uniquely identifies the skill, and both the format and the length of IDs may change over time. A hard-coded length can reject a valid ID.

**Comment 2: use the Foundry credential header.** The Microsoft Foundry form of this request passes the key in a header named `api-key`. The URL in the script is already correct, including the `/anthropic` prefix before `/v1/skills`.

**Comment 3: keep the response body.** Sending output to `/dev/null` throws away the Skill object on success and the error details on failure. Get Skill names two error codes, `organization_on_hold` and `claude_code_key_creator_not_member`, and each arrives with HTTP status 400. The field that distinguishes them is `error.details.error_code` in the body. The general HTTP errors that any method can return are possible as well, so the caller should not assume that every failure is one of those two.

The revised version:

```bash
curl https://$ANTHROPIC_FOUNDRY_RESOURCE.services.ai.azure.com/anthropic/v1/skills/$SKILL_ID \
    -H 'anthropic-version: 2026-10-21' \
    -H "api-key: $ANTHROPIC_FOUNDRY_API_KEY"
```